**Q: A colleague keeps mentioning "the AI-native SDLC playbook." I'm new to this. What is it, and where did its ideas come from?**

It is an Anthropic article on Claude.com, which a follow-up published on December 17, 2026 called the most popular article on the site. The playbook lays out a blueprint for an enterprise software development lifecycle (SDLC) in which AI fully enables each of six stages: plan, design, build, test, deploy and maintain. The goal is that acceleration at one stage isn't bottlenecked by another. The follow-up's authors say the playbook was based on Anthropic's own experience and on its work with large, regulated enterprises, and that governance and auditability were essential components within each step.